**What happens when a Foundry resource lacks Claude Code's default model**

Suppose a Microsoft Foundry resource holds no deployment for the model that Claude Code uses by default on Foundry, and no version has been pinned. Claude Code then does one of two things: it changes over to an older model, or the request fails. A changeover is announced, so you can tell it happened. Look for a message whose opening words are `Switched to <fallback> because <model> is not available`, where `<fallback>` is the older model now in use and `<model>` is the one that was missing.